Start tier placement applies to new organizations on Claude Platform on AWS, the Claude API that Anthropic operates and AWS Marketplace bills. Because signing up always creates a new organization, a company migrating from an existing Anthropic organization begins on this tier too. Check the rate limits before shifting production traffic. If they are lower than your workload needs, you can request higher limits in the Claude Console.